Writing a config validator for a translation agency's tooling, a developer needs an allowlist of models whose token spending can be tuned per request. That control is the effort parameter, which trades response thoroughness against token efficiency and is set through `output_config.effort` in the Messages API. These model IDs support it:

- **Opus:** `claude-opus-5-6`, `claude-opus-5-5`, `claude-opus-5`, `claude-opus-4-8`, `claude-opus-4-7`, `claude-opus-4-6`, `claude-opus-4-5-20251101`
- **Sonnet:** `claude-sonnet-5-6`, `claude-sonnet-5-5`, `claude-sonnet-5`, `claude-sonnet-4-6`
- **Haiku:** `claude-haiku-5-5`
- **Fable:** `claude-fable-5-2`, `claude-fable-5-1`, `claude-fable-5`
- **Mythos:** `claude-mythos-5-2`, `claude-mythos-5-1`, `claude-mythos-5`, `claude-mythos-preview`

The validator can compare a configured model against these 19 IDs before adding the field. Appearing here means a model supports effort, but not that it offers all five levels: `xhigh` and `max` are missing on some of them.